**Continuations without prefill**

A continuation resumes a partial or interrupted Claude response, or extends a previous generation from where it ended. It used to rely on prefill, a partial assistant message in the last turn, which Claude 4.6 and later models and Claude Mythos Preview no longer support. Put the continuation in the user message and include the final text of the interrupted response:

```text
Your previous response was interrupted and ended with `[previous_response]`. Continue from where you left off.
```

In error handling or incomplete-response handling with no UX penalty, retry the request.